`GET /rest/api/3/mypermissions` reports the caller's own permissions in Jira Cloud. Its `permissions` parameter is required and comma-separated, and it also accepts `projectKey` or `issueKey`. According to the jira-api skill in Anthropic's claude-tag-plugins repository, bulk checks go to `POST /rest/api/3/permissions/check`, and `GET /rest/api/3/group/member` lists the members of a group identified by `groupname` or `groupId`.

```
GET /rest/api/3/mypermissions?permissions=EDIT_ISSUES&projectKey=PROJ

POST /rest/api/3/permissions/check
{"projectPermissions":[{"permissions":["EDIT_ISSUES"],"issues":[10001]}]}
```